Passwords, API keys, access tokens and payment credentials must never pass through an MCP client when a server asks a user for them. The Model Context Protocol's 2026-07-28 specification therefore forbids collecting them with an in-band form, whose data is exposed to the client. A server that needs, for example, a user's API key is required to send the user to an external URL, where the interaction happens out-of-band. That required path is URL mode elicitation, and form mode elicitation is prohibited for these secrets.